**Replies fail in a Code session until the user selects Try again**

On a Mac where an organization's corporate launcher starts Claude Code for Claude Desktop on 3P, replies that stop working until someone selects **Try again** are what happens when the gateway token supplied by the launcher expires. Administrators can remove this manual step by having Claude Code renew the token itself. That option isn't available for a gateway address that doesn't use HTTPS, and it requires Claude Desktop 18.35363.0 or a later version.